**Q: I assume the Claude Tag gateway sample is forgiving about issuer URLs, say a trailing slash, and just skips a bad entry. Right?**

No, it is strict on both counts. In the Claude Tag custom gateway sample (anthropics/claude-tag-wif-gateway-sample), every accepted-issuer entry must be an https URL with no trailing slash, and a token's `iss` claim must equal one of the entries exactly. If the issuer list is malformed, the gateway refuses to start.

Signing keys are handled per issuer as well. The gateway keeps a separate key set for each accepted issuer and fetches it from that issuer's own discovery document. The token's `iss` claim selects which key set is used, so a key published by one issuer never verifies a token that names another.